**Q: I assumed the whole pK-12 trainer course on Claude Academy was just "the kit". Isn't every lesson part of it?**

Not quite. "AI Fluency for pK-12 Train the Trainer" on Claude Academy is divided into two parts, and the kit is the second of them. The first part, "Welcome", contains a single lesson, "Introduction: From learner to trainer". The second part is titled "pK-12 Train the Trainer Kit", and it holds the other three lessons: "How to use the kit", "Deck and facilitator guide" and "Learner workbook". So three of the course's four lessons sit under "pK-12 Train the Trainer Kit", while the introduction belongs to "Welcome".